**Our CA is in the macOS System keychain, yet Claude Desktop's inference requests and remote MCP connections still fail certificate verification. What's left to try?**

Give the agent, the Claude Code engine that runs sessions, your private CA certificates as a PEM file. This requires Claude Desktop 4.16336.0 or later on 3P (third-party inference). Set `NODE_EXTRA_CA_CERTS` to the file's path in the `env` block of Claude Code managed settings, for example in `/Library/Application Support/ClaudeCode/managed-settings.json`:

```json
{
  "env": {
    "NODE_EXTRA_CA_CERTS": "/Library/Application Support/ClaudeCode/corp-ca.pem"
  },
  "parentSettingsBehavior": "merge"
}
```

Include `parentSettingsBehavior` in a device's first managed settings, and leave it as it is in existing ones. Quit and reopen Claude Desktop. The agent then trusts those CAs in the Claude tab and in local Code sessions. Include every private root that sessions need, because Claude tab sessions use this file in place of the app's CA list.